Nothing has changed since Anthropic's approval for a glass recycler's shift-handover summarizer, a staff-only tool on Claude Models on Google Cloud (Anthropic managed). Requests to the model that the developer wants still fail with a data retention error, and he has been hunting for a toggle to flip.

The likely missing step is a request to a person. After Enterprise Frontier Safeguards (EFS, in beta) approval on this platform or on Claude Platform on AWS, an eligible organization gets the data retention exemption once it's set to internal use. Anthropic's Verification Portal doesn't ask about use there, so he asks the account team or Anthropic support to set it. The exemption lets an organization that already has Legacy zero data retention (Legacy ZDR) use supported Covered Models, the models that require data retention, under Legacy ZDR. A model that the exemption doesn't support still fails with that error.